**Referencing an uploaded PDF by ID**

To ask Claude about a PDF using only an identifier, the `document` block passed to `client.messages.create` needs a source of type `file` plus a `file_id`. That ID comes from the Files API: with the Anthropic Python SDK, open the PDF in binary mode and call `client.files.upload`. Microsoft Foundry accepts such IDs only with a Hosted on Anthropic deployment. Amazon Bedrock and Google-managed Claude Models on Google Cloud are limited to base64.

```python
client = anthropic.Anthropic()
with open("/path/to/document.pdf", "rb") as f:
    file_upload = client.files.upload(file=("document.pdf", f, "application/pdf"))

content = [
    {"type": "document", "source": {"type": "file", "file_id": file_upload.id}},
    {"type": "text", "text": "What are the key findings in this document?"},
]
message = client.messages.create(
    model="claude-opus-5-6",
    max_tokens=1024,
    messages=[{"role": "user", "content": content}],
)
```